**Q: If manual thinking budgets are on the way out for Claude Opus 4.6, how am I supposed to turn thinking on and decide how deep it goes?**

Two settings share that job. To turn thinking on, Anthropic recommended adaptive thinking when Claude Opus 4.6 launched on February 5, 2026:

```
thinking: {type: "adaptive"}
```

For depth, use the effort parameter, which replaced `budget_tokens` as the control for thinking depth on new models. On the same date, effort gained support for Claude Opus 4.6 and stopped requiring a beta header. The older form, manual thinking with `type: "enabled"` and `budget_tokens`, was deprecated for Claude Opus 4.6 at launch. Requests for that model should therefore use the adaptive setting shown above and leave depth to effort.